# How to get a sign-in app for your Claude connector from creation to Active

Adding Claude as a sign-in option for a remote MCP connector with a Verified listing is a beta feature set up in five steps: create the OAuth app, write the sign-in code, test the connector, publish the app for review, and submit the sign-in option for review. Anthropic reviews the app and the option. This order submits the option once the app is live, though you can send both together if the Claude Console offers that. The first four steps follow.

1. **Create the OAuth app.** Go to **OAuth apps** in the Claude Console and create a sign-in app, or open the one your product already uses. Set it up for your connector. New apps begin in testing, a state in which only the app's test users can sign in.

2. **Write the sign-in code.** Your authorization server needs a Claude button and logic that handles Claude's request. Try the flow on a test server.

3. **Test the connector.** Deploy the changes to the authorization server that your listing uses, and limit the login page's Claude button to test users while the app remains in testing. Open the app from **OAuth apps**, select the **Settings** tab, locate your connector under **Connectors**, and click **Test sign-in**. This lets you test with the **How do you want to sign in?** dialog box, where people choose between **Continue with Claude** and **Use a different login**.

4. **Publish the app for review.** Publishing, if you haven't done it already, is what allows any Claude user to sign in. Wait for the status to read **Active** before moving to the fifth step, submitting the sign-in option.